Seeing host rules that your script never created is normal when listing a Claude Tag Bundle through the beta Claude Tag API, which serves Claude Enterprise organizations only. The results include domain entries, the allow and block rules for hosts, that someone added in claude.ai. A cleanup script should also expect that not everything listed can be changed: the API cannot update or delete those known as read-only entries.